# Troubleshooting Claude Desktop device profiles around v4.16336.0

These three symptoms trace back to managed configuration changes in Claude Desktop v4.16336.0 (2026-11-03).

**Some devices still offer Claude.ai sign-in although the profile says `3p`.**
Check the app version on those devices. Setup in v4.16336.0 offered only the new `deploymentMode` key, but earlier versions read only `disableDeploymentModeChooser`. A profile made in Setup with `3p` therefore leaves Claude.ai sign-in available on those versions. Add `disableDeploymentModeChooser` with the value `true` to the profile, and keep it until every device is updated.

**The status line vanished on part of the fleet.**
Look for `platformOverrides` in the `sessionStatusLine` setting. That member, new in v4.16336.0, picks a different program for `win32`, `darwin` or `linux`, and a device on a system that you leave out runs the setting's own program. An older version that finds `platformOverrides` rejects the entire setting and shows no status line. Take the member out and add it back only after all devices are updated.

**A device profile that used to lock local settings no longer does anything.**
See whether the profile contains only settings past their deprecation date, such as `organizationPluginsUrl`. Such settings used to be a configuration error, and since v4.16336.0 they are ignored. A profile made up only of them previously locked local settings and set aside a served configuration, and it now has no effect. If the Enterprise Admin Console delivers that device's configuration, the configuration applies again, and its retention periods then delete idle sessions for good.